Choosing `auto` rather than `always_ask` for tool approval in Claude Managed Agents does not remove every approval pause. Under `auto`, a tool call still pauses when the server reaches no determination, so the application needs a way to answer in both configurations. A session blocked on that answer is idle with `stop_reason: requires_action`. The event that approves or denies the waiting call is `user.tool_confirmation`, posted to `/v1/sessions/{id}/events`.